To compile C or C++, an agent in an Anthropic-managed sandbox has Clang and GCC 13 ready, plus Ninja, CMake, and make. A Maven or Gradle build runs on OpenJDK 21, a Composer project on PHP 8.3, a Cargo project on the stable Rust toolchain from rustup, and a Go modules project on Go 1.27. These toolchains, in addition to Ruby, Node.js, and Python, ship with the `cloud` environments of Claude Managed Agents, which is in beta.